**Q: I'd love to automate approvals for computer use. Could my `confirm` function check whether Claude is about to click the right button and skip the human entirely?**

`confirm` doesn't get the information for that check. In the computer toolset (beta, in the Anthropic Python and TypeScript SDKs), the SDK calls `confirm` before every action, and the function sees the action and its input but not the screen. A person watching the desktop can see what sits at the point Claude wants to click. One workable pattern splits the approvals: `confirm` approves `screenshot` actions automatically and sends every click and every `type` action to an operator, the person watching the desktop. Your own code shows the operator the action and returns their answer.